Harvest season is ending, and the developer of an orchard co-op's picking-schedule assistant is switching off Claude's private route to the scheduling tools until next year. Rewriting the container setup from scratch would be tedious, yet she worries that keeping the files means keeping secrets.

For an MCP tunnel on Claude Platform (research preview) deployed with Docker Compose, the split is clean. Neither `docker-compose.yaml` nor the `config/` directory contains secrets. She may keep both for re-provisioning later, or remove them if the tunnel will never return.

The sensitive material is elsewhere. Private keys and certificates sit in `data/`, as does the tunnel token at `data/tunnel-token` in the programmatic flow; in the manual flow the token is in the shell environment. After running `docker compose down` and archiving the tunnel in the Claude Console's **MCP tunnels** list, she deletes that directory:

```bash
sudo rm -rf data
```